**Q: Show me the whole round trip in Python, by hand: ask, run several tools, get Claude's answer.**

With `ANTHROPIC_API_KEY` set in the environment, `messages` and `tools` defined, and `run_tool` as your own function, the Anthropic Python SDK version is:

```python
client = Anthropic()
response = client.messages.create(
    model="claude-opus-5-6", max_tokens=1024, messages=messages, tools=tools
)
tool_results = [
    {"type": "tool_result", "tool_use_id": b.id, "content": run_tool(b.name, b.input)}
    for b in response.content
    if b.type == "tool_use"
]
messages.extend(
    [
        {"role": "assistant", "content": response.content},
        {"role": "user", "content": tool_results},
    ]
)
final_response = client.messages.create(
    model="claude-opus-5-6", max_tokens=1024, messages=messages, tools=tools
)
```

The first request yields the `tool_use` blocks, which are Claude's tool requests. The history then gains the assistant turn and one user message holding every result, and an identical `create` call returns the final answer. For most applications, the SDK Tool Runner handles this work for you.